**Q: Just checking: the Zoom plugin's high-volume meeting architecture queues outgoing meeting commands too, and not only incoming webhooks?**

That's right. For backpressure and queueing, the distributed meeting architecture in the partner-built Zoom plugin (GitHub repository anthropics/knowledge-work-plugins) says to queue all webhook events and meeting commands, so both directions of traffic pass through queues. It also says to use a DLQ, a dead letter queue, for poison messages, meaning messages that keep failing when processed. Those messages are moved aside to the DLQ. The reference topology lists Kafka, SQS or Rabbit for the webhook queue and includes a Dead Letter Reprocessor among its recovery services.